**The "Still worse" outcome and the `as-tool` verdict**

Anthropic's single-agent-loop-kit has a recommendation for a fold that is still worse on the eval, a fold being the replacement of a subagent by a skill and tools in the main agent. The kit recommends reverting, keeping the subagent, and changing its verdict to `as-tool`. It also says to write down which tasks the fold lost on, because that is useful to whoever tries again after a model upgrade. As with the other outcomes, the person makes the call.